**My understanding was that the sandbox vanishes the moment Claude's script ends, so nothing from programmatic tool calling gets kept. Is that right?**

That assumption is wrong. Programmatic tool calling, the Claude API feature that lets Claude invoke your tools from code it writes, is built on code execution containers, and data is retained for up to 30 days. For that reason the feature is not eligible for zero data retention (ZDR).

Keeping intermediate tool results out of Claude's context window is a separate property from retention. The model doesn't read those results, but the feature still runs on containers, so the 30-day limit and the ZDR ineligibility apply.